A platform engineer wants to back up earlier drafts of a status page that her team has republished dozens of times from Claude. Her export shows about twenty drafts, with titles and dates but no actual page content.

That is how `GET /v1/compliance/apps/code/artifacts` in the Claude Compliance API describes history. Each Artifact's `versions` array covers up to roughly 20 of the most recently published versions, and older versions are not retained. The entries are metadata only: an opaque `id`, a `created_at` timestamp that can be null, and a `name`.

To download a version's content, she combines the Artifact's `id` with the version's `id`:

```
GET /v1/compliance/apps/code/artifacts/{artifact_id}/versions/{version_id}
```

A Claude Doc or a Claude Sheet is an exception. Its `versions` array is empty, so this per-version route is not how its text or data is fetched.